Claude Community Ambassadors, the members of Anthropic's program for local Claude community leaders, are asked to observe a limit on outside roles. Anthropic asks that they not also be an ambassador for a company whose core business competes with Anthropic's. Applicants who are unsure should mention it in their application, and Anthropic will follow up.